**Case study: choosing a Foundry deployment for a market research assistant**

A developer is building an assistant on Claude in Microsoft Foundry. It reads about 400k tokens of analyst reports per request, searches the web, and may later compute statistics with code execution.

*Which models can run either way?* Eight models are offered both hosted on Azure and hosted on Anthropic: Claude Opus 5.5 (`claude-opus-5-5`), Opus 5 (`claude-opus-5`), Opus 4.8 (`claude-opus-4-8`), Sonnet 5.6 (`claude-sonnet-5-6`), Sonnet 5.5 (`claude-sonnet-5-5`), Sonnet 5 (`claude-sonnet-5`), Haiku 5.5 (`claude-haiku-5-5`), and Haiku 4.5 (`claude-haiku-4-5`). Starting from this list keeps both hosting options open.

*Does the input fit?* The context window removes one candidate. Claude Haiku 4.5 has a 200k-token window on Foundry, as does the deprecated Claude Opus 4.5, while every other available model has 1M tokens. Seven of the eight remain, and the developer picks Claude Sonnet 5.6.

*Is basic web search enough?* An Azure-hosted deployment supports only `web_search_20250305` and `web_fetch_20250910`. Dynamic filtering, response inclusion, and cache bypass are unavailable there, and a later tool version returns `400 Bad Request`. The first release needs only basic search, so Azure hosting works.

*What happens when code execution arrives?* Code execution is available on Foundry only for deployments hosted on Anthropic, and the same holds for Agent Skills, programmatic tool calling, and the Files API. Sending any of them to the Azure-hosted deployment returns `400 Bad Request` by design. Claude Code detects an Azure-hosted deployment and adapts its feature set automatically, but this application builds its own requests.

For the second release, the developer creates a Claude Sonnet 5.6 deployment hosted on Anthropic, passes the new deployment name in `model`, and deletes the old deployment after traffic has moved. The later web tool versions become available too.